A Claude Code user running Claude Opus 4.7 who wanted more effort than `high` but less than `max` gained a step between the two in release 2.1.111. It could be picked in the model picker, passed through `--effort`, or set with `/effort`, the command for trading speed against intelligence. That release tied the step to Opus 4.7, with other models falling back to `high`. The intermediate level is named `xhigh`.